Long research questions in a genealogy app for Mac prompted its developer to wrap every Claude call in a hand-written timer. He would also like Claude to search the web for archives, and he is unsure which host the requests are addressed to.

All three concerns map to parameters of one initializer in Claude for Foundation Models, the beta Swift package that brings Claude to Apple's Foundation Models framework on the OS 27 betas. `ClaudeLanguageModel` is usually created with `name`, the model, and `auth`, the credential. It also takes:

- `timeout`, the package's own setting for what his timer was attempting;
- `serverTools`, for server-side tools, a group that includes web search and code execution;
- `baseURL`, the address requests go to, which is `https://api.anthropic.com` when left unset.

The configured model is then passed to a `LanguageModelSession` as usual.